Platform availability for thinking titles is beta everywhere they are offered: the Claude API, Amazon Bedrock, Claude Platform on AWS, Claude Models on Google Cloud (both Anthropic managed and Google managed), and Microsoft Foundry. Titles are short status lines that the Messages API streams while Claude thinks. On Amazon Bedrock's `bedrock-runtime` endpoint, Claude 4.6 and earlier models might refuse the `thinking-display-titles-2026-12-01` header with a 400 error. When that happens, drop the header and pick another display value.